The `pptx-author` skill in Anthropic's financial-services repository shows a `python-pptx` pattern for building a deck as a file. It imports `Presentation` from `pptx` and `Inches, Pt` from `pptx.util`, opens the firm template if one is provided or `Presentation()` otherwise, adds a title-only slide, sets the title text and saves under `./out/`.

```python
from pptx import Presentation
from pptx.util import Inches, Pt

prs = Presentation("./templates/firm-template.pptx")  # if a template is provided
# or: prs = Presentation()

slide = prs.slides.add_slide(prs.slide_layouts[5])    # title-only
slide.shapes.title.text = "Valuation Summary"
# ... add tables / charts / text boxes ...

prs.save("./out/pitch-<target>.pptx")
```